A parking-garage operator's script prints the prompt and the reply of each message that Anthropic flags. It crashed on one record while reaching into a reply that wasn't there.

The script reads from the beta Safety Cases API, part of the Compliance API, which returns the flagged messages listed in a Safety Case (Anthropic's record for a team to investigate). In each read, `details` names the `message_id` and `model`, while `details.content` holds the stored `request` and `response`. An excerpt:

```json
"details": {
  "type": "message",
  "message_id": "msg_01XFDUDYJgAACzvnptvVoYEL",
  "model": "claude-opus-5-6",
  "content": {
    "type": "create_message",
    "request": {
      "model": "claude-opus-5-6",
      "max_tokens": 1024,
      "messages": [{ "role": "user", "content": "Hello, Claude" }]
    },
    "response": null
  }
}
```

A `null` `response` means that no response was stored. The script should check for it and print the request's `model`, `max_tokens`, and `messages` alone in that case.